**Questions and Answers: Skills in the Bright Data Plugin for Claude Code**

*How many skills does the plugin include?*
Its Claude marketplace listing is inconsistent on this point. The description counts 9 skills, and the tagline at the top says 7.

*What areas do the skills cover?*
Five are named: web scraping, search, structured data feeds, a guided scraper builder and access to MCP tools.

*How large is the MCP toolset, and what is it for?*
The plugin opens up 60+ MCP tools. Their stated purpose is advanced browser automation and data collection.

*What does the scraper builder skill do?*
It leads the user through a 6-phase workflow whose aim, in the listing's words, is "creating production-ready scrapers". The workflow begins with requirements gathering and site reconnaissance and continues to selector extraction, pagination handling and final assembly.

*What are the background skills?*
These are skills that supply best-practice references. They cover five Bright Data offerings: Web Unlocker, SERP API, Web Scraper API, Browser API and Python SDK.

*Why does the plugin include those references?*
They concern the code that the agent produces. The listing says the references help the agent write correct, efficient integration code.